A landscaper's crew lead forgot to clock out on Wednesday, and the owner wants the time record fixed before payday. He remembers that the truck came back at the end of the afternoon but has not yet told the assistant an actual time. The payroll-prep skill in Anthropic's small-business plugin tells Claude not to write a punch, that is, a clock-in or clock-out time, that the owner did not state. The `record_time` tool carries only times the owner gave, and Claude uses it only after the owner has seen the entry. Two things must happen first: the landscaper states the clock-out time himself, and Claude shows him the entry it is about to write. Until he supplies a time, the shift is reported as unknown hours under the crew lead's name and the date.